**Q: I manage a parent org with several child orgs. How do I tell which child the tokens belong to? `organization_id` is always null for me.**

It stays null until you group by it. On the Claude API's beta endpoint `GET /v1/organizations/analytics/usage`, add `organization_id` to `group_by[]`:

```
GET /v1/organizations/analytics/usage?starting_at=2026-03-01T00:00:00Z&group_by[]=organization_id
```

On a parent organization's report across its children, `group.organization_id` then holds the UUID of the child organization the usage belongs to. Child organizations with HIPAA readiness enabled are left out of that report, and if all children have it enabled, the request returns a 400 error. To narrow the report to certain children, use the `organization_ids[]` filter, which requires an API key created at the parent organization level.